Amara, a backend developer, drafted rules for her team's security scanner that say little more than "ignore login warnings." A colleague reading the draft cannot tell what the line covers or why it is there.

Two best practices in the Claude Code Security Reviewer documentation address this for custom false positive filtering instructions, the text file of criteria that filters out findings that are not real vulnerabilities. The first is to be specific by including details about the security architecture. The documentation's example is "We use AWS Cognito for all authentication". The second is to document assumptions by explaining why certain patterns are excluded, as in its example "k8s resource limits prevent DOS".

Amara rewrites each entry so that it names the component her team actually relies on and states the reason for the exclusion.